Write access to the repository is required for three of the ways to control Claude's PR Steward agent on a GitHub pull request: starting it with a comment, stopping it with a comment, and starting it by adding its label. The remaining way follows GitHub's label permissions instead. Anyone whom GitHub allows to remove labels can stop PR Steward by taking off `claude-pr-steward-watching`.